**`azure_key_vault`: settings, sign-in and scope**

`azure_key_vault` is the `secret_store` type for keeping a self-hosted Claude Managed Agents server's credential secrets in Azure Key Vault.

```yaml
secret_store:
  type: azure_key_vault
  vault_url: https://my-vault.vault.azure.net
  prefix: cma-server-prod--
```

The server signs in with Microsoft Entra ID, the same way as for Microsoft Foundry. Although the block has a `prefix`, an Azure role applies to the entire key vault. For that reason, `vault_url` should point to a key vault that belongs to this deployment alone and uses Azure role-based access control.